**Work that exists only on the session's machine**

A pushed branch, an opened pull request, and a draft posted into a Slack thread are all safe when the machine behind a Claude session stops mid-turn, and the conversation itself also remains. A file or draft that never left that machine is different, because a fresh machine may not have it. This split applies whenever Claude Tag reports a disconnect, the event behind messages such as "I lost my connection".